**One total, one cap, whichever team a session bills**

Switching between `platform-claude-opus-4-8` and `data-claude-opus-4-8` changes which team's Bedrock application inference profile AWS charges, yet the developer's usage still accumulates in one total per period against one ceiling. Unless configured otherwise, that ceiling is the smallest cap among the developer's groups. This is how spend limits in Claude apps gateway treat someone who works for two teams.